**Q: I administer a Claude apps gateway and we're on Google Cloud. Can the gateway send its telemetry directly to Google?**

Yes, from Claude Code 2.1.284 (September 28, 2026). That release added a Google authentication option for the Claude apps gateway's `telemetry.forward_to` destinations, the places where the gateway forwards telemetry. The option is written like this:

```
auth: { google: {} }
```

With it on a `telemetry.forward_to` destination, telemetry can be exported straight to Google Cloud's OTLP endpoint. Authentication uses the gateway's own Google Cloud credentials, and the `google` object is left empty as shown. The setting belongs to the Claude apps gateway's telemetry destinations, so it is something the gateway's administrator configures.